# Migration guide: handing a hand-edited Claude Enterprise plugin over to automation

Suppose administrators have maintained an organization-owned plugin in claude.ai, and a pipeline using the Plugins API will now release it. The write steps need an Enterprise Admin API key with `write:plugins`.

**1. Read the current state.** Check `served_version_pinned`. It may already be `true`, because an administrator choosing a version in claude.ai pins the plugin, and so does a member's or administrator's publish that goes through. No action removes a pin; it can only be set again.

**2. Pin before the first upload.** With content scanning on, an API upload never waits for its background scan. If it becomes the served version, members lose the plugin until `content_scan` reads `completed` with `pass` or `warn`. Choosing the current version with `POST /v1/organizations/plugins/{plugin_id}` keeps members on it during the scan. This pin is permanent.

**3. Send that request even on a pinned plugin.** When the pin was last set in claude.ai, an administrator's save there might be served without anyone choosing it, if the newest version before the save was the served or a waiting version. `served_version_pinned` stays `true` throughout. If the newest version was another one, such as an unserved API upload, the save is only stored. After a pin set through the API, every such save is stored until someone chooses it. No field records the pin's origin, and API pins from before November 8, 2026, should be treated as set in claude.ai.

**4. Upload, test, promote.** Uploads to `POST /v1/organizations/plugins/{plugin_id}/versions` now advance `latest_version_id` without being served. Promote by setting `served_version_id`; an earlier version rolls back.

**5. Repeat the request on every run,** including runs where the desired version is already served.